**Q: We already have a workforce identity pool in Google Cloud, so I assumed I'd point Claude Tag at that. What exactly goes in the provider field?**

A workforce identity pool won't work, because Claude Tag's federated agent access doesn't support them. A Google Cloud identity needs a provider in a workload identity pool instead. In the **Workload identity provider** field, enter that provider's full resource name:

```
//iam.googleapis.com/projects/<number>/locations/global/workloadIdentityPools/<pool>/providers/<provider>
```

The project must be numeric, so `<number>` is a project number. Replace `<pool>` and `<provider>` with your own values, and enter the whole string, starting from `//iam.googleapis.com`, rather than only the provider's short name.